Running Managed Agents sessions in persistent sandboxes that share an EDGAR disk, rather than in local Docker containers, takes some extra preparation in claude-quickstarts: Archil credentials, `pip install -r requirements.txt`, and a single run of `python seed.py` to load the data. Sessions are then created through the wrapper script `./fanout.sh`. On the host, the polling arrangement matches the Docker demos, except that the handler for each claimed session is `on-work.py` rather than `on-work.sh`. The demo built this way on Archil persistent sandboxes is `archil/`.